**Welcome note for a new Claude Console administrator**

Our team uses Claude Models on Google Cloud (Anthropic managed), the Claude API that Anthropic runs and that we reach through our Google Cloud project. Here is what to expect on your first visit to the Claude Console.

Don't look for an email login, because this offering doesn't let you sign in to the Anthropic organization with an email address. Go to the Claude page in the Google Cloud console and click **Open Claude Console**. Google Cloud IAM decides whether you may proceed. You need `roles/claude.admin` on the project, the only one of the three predefined roles that opens the Claude Console.

One of several things happens next:

- **A Google consent screen might appear.** Pick the Google account that you use in the Google Cloud console. Watch for a checkbox labeled **See, create, edit, and delete your Anthropic-managed Claude Platform resources**. If it is there, select it before you click **Continue**. Skipping it leaves the Claude Console unable to connect, and it asks you to try again.
- **No consent screen appears if you use Workforce Identity Federation.** People who sign in that way don't get it.
- **An "Access blocked" page might appear.** It carries an error code such as `access_not_configured` or `admin_policy_enforced`, and it can display a message from the administrator or a way to request access. Our Google Workspace or Cloud Identity administrator lifts the block by allowing the Claude Console app in the Google Admin console.

The consent screen concerns the Claude Console only. It doesn't apply to API and SDK calls made from your own code.